The `computer_20251124` tool version gives desktop control, in beta, to Claude Fable 5.1, Claude Fable 5, Claude Mythos 5.1, Claude Mythos 5, Claude Opus 5, Claude Opus 4.8, Claude Opus 4.7, Claude Opus 4.6, Claude Opus 4.5, Claude Sonnet 5, and Claude Sonnet 4.6. Claude Opus 4.5 is deprecated on Anthropic-operated platforms. Requests carry the `computer-use-2025-11-24` beta header with a computer use `tools` entry like this:

```json
{
  "type": "computer_20251124",
  "name": "computer",
  "display_width_px": 1024,
  "display_height_px": 768,
  "display_number": 1
}
```